**Q: I've been building OAuth integrations for a while, and I always assumed `state` and PKCE cover different attacks, so a Zoom app can use both. Is that how the Zoom plugin sees it?**

Yes. The state-parameter guide in the Zoom plugin's OAuth skill, part of the partner-built plugin in Anthropic's knowledge-work-plugins repository, recommends using both for maximum security. Each one handles a separate threat. The `state` parameter, a random value the app sends with the authorization request and checks in the callback, provides CSRF (Cross-Site Request Forgery) protection. PKCE, which works with a `code_verifier` and a `code_challenge`, protects against authorization code interception. In the guide's combined example, `state` is verified first in the callback, and the `code_verifier` is then supplied when the authorization code is exchanged for tokens.